Lighthouse, Carta Healthcare's clinical data abstraction platform, processed over 22,000 surgical cases annually across 14 hospitals at one large health system, according to Anthropic's April 8, 2026 article. Inter-rater reliability there reached 98-99%. The article identifies inter-rater reliability as the industry's standard measure of abstraction accuracy, where abstraction means turning patient records into registry-ready data. The figures describe that single health system.